A support manager asked Claude in Slack how many customers had complained about a billing change. The reply was a crisp, confident number. She later noticed it was far too low, because complaints had also landed in a second channel and in the previous month.

This matches the most common kind of wrong answer from Claude Tag, which is Claude working in Slack channels and DMs. The answer is usually incomplete: Claude queried one source or one date range and reported what it found as though it were the whole picture. Claude can be wrong even when it sounds certain, so a firm tone says nothing about coverage. Before passing a count along, she can check the source links Claude posted and ask "which channels did you search?" to see what the number actually covers.